Saved work from the Claude Science desktop app won't be deleted now that the standalone app has closed, but it won't move to Claude automatically either. To have it in Claude, where Claude Science now is, it has to be added at claude.ai/move-claude-science. Access to the app ended on December 16, 2026, or January 8, 2027 for Enterprise plans.